`num_sessions` and `lines_of_code` both live under `core_metrics` in the Claude Code Analytics API, an Admin API. `num_sessions` is the number of distinct Claude Code sessions initiated by the actor, meaning the user or API key. `lines_of_code` is an object whose `added` and `removed` values total the lines Claude Code added and removed across all files.

```json
"num_sessions": 5,
"lines_of_code": {
  "added": 1543,
  "removed": 892
}
```